`brief-section-drafter`, a skill in the litigation-legal plugin of Anthropic's claude-for-legal repository, has a verbatim-quote rule. Claude must never put quotation marks around words attributed to opposing counsel, a witness, the court or any record document unless it has the exact passage open and can cite it. Working from memory or from a summary means no quotation marks. The skill reasons that an almost-right quote is worse than a paraphrase, because it misrepresents the record, is sanctionable if filed and will be caught.